The tax or VAT ID field in Claude Console sign-up is conditional on location. It is not on screen from the start: the person creating the organization first enters address information, and the field then appears if that address is eligible for tax purposes. With an address that is not eligible, the sign-up flow does not show the field.